**How can I nudge Claude toward picking elements by their tags instead of guessing pixel positions in the browser use tool?**

You have two levers: your prompt, and what your executor sends back. The Claude API's browser use tool (`browser_toolset_20260801`) supports two targeting styles. One is an element reference such as `ref_2`, which comes from `read_page` or `find` output. The other is a viewport-pixel coordinate. On the supported models, `claude-opus-5-5` and `claude-sonnet-5-5` among them, Claude uses both styles and moves between them according to what each page exposes, so expect a mix over a task. A reference exists only if your executor returned it, so tagged page reads are what make reference targeting possible. Keep coordinate handling implemented as well, because some content has no useful node in the accessibility tree.